An IT administrator at a manufacturing firm is setting up tools for the general counsel, who asks two questions: can the update requests to outside law firms appear in her email ready to review, and where is the lasting copy kept?

In the Litigation Counsel Plugin (`litigation-legal`) of Anthropic's claude-for-legal repository, `/litigation-legal:oc-status` writes markdown drafts into the `oc-status/` folder. When the Gmail MCP is authenticated, the command also creates Gmail drafts in the user's inbox. The Gmail MCP is an MCP server integration that is not bundled with the plugin, so the administrator has to configure it in the environment. Without it, outputs are written to files for manual sending.

The two copies serve different roles. The markdown files in `oc-status/` are the persistent record, and the Gmail drafts are the action layer that the general counsel works from.